`AllowPackageManagers` and `AllowMCPServers` are boolean fields of `anthropic.BetaLimitedNetworkParams` in the Anthropic Go SDK. They apply to a Claude Managed Agents cloud environment that uses limited networking, which is chosen through the `OfLimited` variant of `anthropic.BetaCloudConfigParamsNetworkingUnion`. Setting the first with `anthropic.Bool(true)` allows package managers, and setting the second the same way allows MCP servers.

```go
Networking: anthropic.BetaCloudConfigParamsNetworkingUnion{
    OfLimited: &anthropic.BetaLimitedNetworkParams{
        AllowPackageManagers: anthropic.Bool(true),
        AllowMCPServers:      anthropic.Bool(true),
    },
},
```